**I've implemented form elicitation already. What does the sequence look like for the URL variant, and what's this `requestState` doing in it?**

In the Model Context Protocol (MCP), specification version 2026-07-28, URL mode elicitation proceeds like this:

1. The client sends `tools/call` with id 1.
2. The server creates a `requestState` encoding the URL info and replies with an `InputRequiredResult` holding `elicitation/create` in URL mode plus that `requestState`.
3. The client obtains the user's consent and opens the URL in the browser.
4. The client retries `tools/call` with id 2, the accept response and the `requestState`.
5. The server uses `requestState` to discover the URL info. It may block until the request is fulfilled or respond with another `InputRequiredResult`.
6. After the browser interaction completes, the server continues processing and returns the result for id 2.

URL mode dates from version `2025-11-25` and may change in future revisions.